An operations engineer keeps writing throwaway scripts just to try prompts for a log summarizer. She would rather test from her terminal.

The `ant` CLI sends Claude Messages API requests directly. This one goes to Claude Opus 5.6:

```bash
ant messages create \
  --model claude-opus-5-6 \
  --max-tokens 1024 \
  --message '{"role": "user", "content": "Hello, Claude"}'
```

To send several turns, she can repeat `--message`, once for each message. When the flags get unwieldy, `ant messages create` also takes the request as YAML in a heredoc, which is text written inline in the shell command. The keys are `model`, `max_tokens` and `messages`:

```bash
ant messages create <<'YAML'
model: claude-opus-5-6
max_tokens: 1024
messages:
  - role: user
    content: Hello, Claude
  - role: assistant
    content: Hello!
  - role: user
    content: Can you describe LLMs to me?
YAML
```

Note the spelling difference: the flag is `--max-tokens`, while the YAML key is `max_tokens`.